The client ID and the client secret of an OAuth app for signing in with Claude (beta) need different handling. The client ID is public, and you copy it from the app's page in the Claude Console. The client secret, used by confidential clients, appears a single time, after you click **Create client secret** and follow the prompts. Copy it at that moment, store it on your back end, and never place it in source code.